Suppose a developer reorders the template that builds an agent's Claude API requests, and the diff looks safe for prompt caching. Only response data can confirm that, and the confirmation is repeated whenever prompt assembly changes. After the loop has run long enough to warm the cache, cached reads should far outnumber regular input, while new cache writes should be about as large as a single turn instead of the entire conversation. In the usage data, reads appear as `cache_read_input_tokens`, regular input as `input_tokens`, and writes as `cache_creation_input_tokens`.